**Q: I've bought plenty of fintech tools over the years, one per problem. My assumption is that Anthropic's guide recommends the same with AI: a separate fix for each issue. Correct?**

No. Anthropic's financial services guide to building autonomous AI agents sets AI agents against that pattern. It describes the one-tool-per-problem habit as "patching each problem with point solutions", a point solution being a fix aimed at a single issue. According to the guide, leading teams are doing something else: they are deploying AI agents that take on interconnected challenges, meaning problems that are linked to one another. The guide attaches a condition to that description, which is that these agents do their work within the institution's existing constraints.